**Comparison: four ways to step away from self-hosted Claude Managed Agents on Compose**

On the development Docker Compose stack, leaving a chat, archiving a session, stopping the stack and erasing its data reach progressively further.

| Action | Purpose |
|---|---|
| Ctrl+C in the `ant` chat | Leave the chat while the session keeps running |
| `ant beta:sessions archive --session-id <session-id>` | Free capacity when unused sessions hold all the workers |
| `docker compose down --remove-orphans` | Delete the containers, keeping the database and the session file volumes |
| The two erase commands below | Permanently remove agents, sessions and their files |

The first two actions work together when a tool call is stalled because every worker (the processes that run sandbox containers) is taken. Exit the chat with Ctrl+C, archive the sessions you no longer use, and rejoin with `ant beta:sessions connect "$SESSION_ID"`, where `SESSION_ID` holds the stalled session's ID. Its tool call completes when a worker picks that session up.

The third action, run in the terminal kept for `docker compose`, is the ordinary way to stop the stack.

The fourth is permanent. It removes the database first and the session volumes second:

```bash
docker compose down --remove-orphans -v
docker volume rm $(docker volume ls -q --filter label=cma-server.project=cma-server)
```

A custom Compose project name requires two changes before these commands run. Export the name as `COMPOSE_PROJECT_NAME`, and write it in place of `cma-server` after `project=` in the second command. Without both changes, the commands can destroy the data of a different stack.